So that an agent can catch something like an outlier cluster in a UMAP it just plotted, and filter it before continuing, Claude Science returns each figure to the agent's context for QC. The data behind such plots does not need to be read in again: after one load, dataframes, variables, and loaded models remain in memory for the entire analysis, in Python or R. Anthropic lists this design choice for Claude Science under the name persistent kernels.